**I've been assuming that handing work to a small model is free savings, and that a good delegation prompt closes any quality gap. True?**

Neither held on Anthropic's internal coding benchmark of 134 repository tasks on Claude Managed Agents. There, Claude Opus 5.5 at `medium` effort acted as orchestrator, delegating to Claude Haiku 5.5 subagents also at `medium`. The baseline, Claude Opus 5.5 alone at `medium`, passed 72.1% at $4.78 USD per attempt.

With subagents and no added prompt, 68.8% of attempts passed at $3.35 USD each: 30% cheaper and 3.3 percentage points lower. With a 113-word delegation prompt as the orchestrator's system prompt, 67.9% passed at $3.27 USD: 32% cheaper and 4.2 points lower. Costs cover tokens at list prices with 5-minute caching and omit session runtime.